**"This organization already has the maximum number of tunnels it may create." What's the max, and how do I get past it?**

A Claude Enterprise organization has a limit of 10 MCP tunnels. That message and **Limit of 10 tunnels reached** share the same two fixes: remove a tunnel that you don't use, or ask your Anthropic account team about the limit.

Removal deserves care, because removing a tunnel archives it and archiving is permanent. Do it together with the person who runs that tunnel's stack, the software deployed with Helm or Docker Compose. If someone later runs setup against the archived tunnel, setup fails with a 400 for an archived tunnel, and the fix is to set up a new tunnel.